Middleware rewrites, meaning edits that a library, proxy or gateway makes to requests passing through it, are changes to the caller's history as far as the Claude API is concerned. On models with preserved thinking, a change to the system prompt, tools or an earlier message can invalidate later thinking, fail the prefix check and bring a 400 error. The caller might be unable to see the edit, let alone fix it. For that reason the intermediary should let the 400 error reach the caller instead of hiding it.